The Motherboard connector allows Claude to read a company's SOPs (standard operating procedures) stored in Motherboard, the service knowledge platform for field service teams. Claude can also open the exact pages of service manuals and source documents, and those pages include their page images. Beyond reading individual items, Claude can search service knowledge across all of this material.